**Q: I've been comparing MCP servers in the Claude marketplace, and I figured the Salesforce one would have a long list of tools, one for cases, one for campaigns and so on. Is that how it's laid out?**

No, the list is short. The Claude marketplace listing for the Salesforce Headless 360 MCP Server, a Beta Service, names four tools:

- `describe`
- `discover`
- `dispatch`
- `dispatch_readonly`

None of the four is named after cases, campaigns, accounts or opportunities, although the listing says knowledge workers can summarize cases, create campaigns and reason across accounts and opportunities. Two of the names share a stem, `dispatch` and `dispatch_readonly`, and they appear as separate tools.